# A week of deletions: what the Compliance API still returns on Friday

A Claude Enterprise organization exports session transcripts once a week, on Friday. It has no custom conversation retention period and has not enabled HIPAA readiness. During the week, five things happen.

**Monday.** A user deletes a chat from which Claude had started a session in the cloud. Remote transcripts have no default retention period, yet this one is deleted with its chat. A custom retention period removing the chat would have had the same effect.

**Tuesday.** Someone deletes a scheduled task, and the sessions that its runs started go with it.

**Wednesday.** A user deletes a project in the new projects experience, which removes the sessions of its conversation and threads. Deleting the project through the Compliance API would also have removed its remote sessions.

**Thursday.** An administrator removes the organization-wide installation from the Slack Enterprise Grid. Claude Tag transcripts, which also have no default retention period, survive this step. They would be deleted by disconnecting the workspace or Grid, uninstalling the Slack app from a workspace, deleting the channel in Slack, or removing the channel from Claude Tag (apart from what a channel removal leaves). Export them before removing a channel or disconnecting a workspace.

**Friday.** A two-year-old local Claude Code transcript is still available, since local retention defaults to 6 years. A finite custom period would replace that figure, and HIPAA readiness sets it to 30 days.

The same timing risk affects Claude in Chrome, the browser side panel extension. Retention can remove its conversations first, and a remote session or chat that the user has deleted returns no message content, so its export needs a regular schedule.